Rust developers who want to register and activate a Google Cloud Storage bucket as customer-owned storage, for Claude Platform's Enterprise Frontier Safeguards beta, must first enable the Admin API methods in the Anthropic Rust SDK. Those methods sit behind a Cargo feature of the `anthropic` package. The feature is called `admin`, and this command adds the SDK with it switched on:

```bash
cargo add anthropic --features admin
```